Telling an audio quality update from a video or screen share update in the Zoom Meeting SDK for Windows comes down to four constants. `MeetingComponentType_AUDIO` marks audio, `MeetingComponentType_VIDEO` marks video, `MeetingComponentType_SHARE` marks screen share, and `MeetingComponentType_Def = 0` stands for default/unknown. The Zoom plugin's Service Quality Monitoring example switches on them to pick a label inside its `onUserNetworkStatusChanged` callback. Together they make up the `MeetingComponentType` enum.

```cpp
const char* typeStr = "";
switch (type) {
    case MeetingComponentType_AUDIO: typeStr = "Audio"; break;
    case MeetingComponentType_VIDEO: typeStr = "Video"; break;
    case MeetingComponentType_SHARE: typeStr = "Share"; break;
    default: typeStr = "Unknown"; break;
}
```